The match guard `if event.evaluated_permission == "allow"` limits which custom tool calls a Python loop answers while following dynamic workflow runs in Claude Managed Agents (beta). TypeScript reaches the same result by leaving the case early.

```python
case "agent.custom_tool_use" if event.evaluated_permission == "allow":
```

```typescript
if (event.evaluated_permission !== "allow") break;
```

Neither form touches a call paused for confirmation, marked `ask`; that call waits indefinitely until a separate branch answers it. Make that branch deny when no one is attending. Never have it allow every call, since `always_ask` would then behave as always allow.